A platform engineer at a growing logistics company automates nearly all of her infrastructure with scripts. The exception is the company's Claude organization, where she still clicks through Console screens by hand whenever something changes, and she has considered scripting a browser to do it.

The Claude Admin API is the interface for this job. Released on November 21, 2024, it lets users manage their organization's resources programmatically, through code. She can build her automation on Admin API calls instead of simulated clicks. One later change matters for such scripts: since January 7, 2027, API keys by default cannot perform sensitive actions, such as inviting members, in a Claude Console organization, and an access token is used for those instead.